# Worked example: a 60-minute limit on a Linux host for Claude Desktop SSH sessions

An administrator wants Claude Code engines on a shared Linux host to stop after an hour with no connection from Claude Desktop. Every connecting device runs Claude Desktop 6.6395.0 or later, which this limit requires.

She tells users first and rehearses on a host where nobody else has work running. Setting or lowering the limit acts on existing work: any remote server (the host process that Claude Desktop connects to) already unconnected for longer than the new limit stops within two minutes and ends its engines, and their running turns are lost. Her notice adds that nearly everything the engines started goes with them, `tmux` servers and `nohup` jobs included. Claude Desktop's terminal tabs and work started from a login outside Claude Desktop are unaffected.

No other account owns `/etc/claude-desktop-ssh` or has been able to write to it. Otherwise she would replace the whole folder instead. As root, she runs:

```bash
install -d -m 0755 -o root -g root /etc/claude-desktop-ssh &&
rm -f /etc/claude-desktop-ssh/settings.json.new &&
printf '%s\n' '{"unattendedLimitMinutes": 60}' > /etc/claude-desktop-ssh/settings.json.new &&
chown root:root /etc/claude-desktop-ssh/settings.json.new &&
chmod 0644 /etc/claude-desktop-ssh/settings.json.new &&
mv -fT /etc/claude-desktop-ssh/settings.json.new /etc/claude-desktop-ssh/settings.json
```

Any adaptation keeps the `rm -f` line and the `-T` option.

The value is an unquoted whole number of minutes. Writing `10` would give 15 minutes, because 1 to 14 count as 15, and `50000` would give 43200 (30 days), the cap. `0`, negative numbers, fractions, and an empty file are errors.

To switch the limit off later, she runs this as root:

```bash
rm -f /etc/claude-desktop-ssh/settings.json
```